**Continuation prefills and their two successors**

Continuation prefills resumed an interrupted or partial response by handing the text back as the last assistant message. Claude 4.6 and later models and Claude Mythos Preview return a 400 error for that. One successor is a user message that includes the final text of the interrupted response:

```text
Your previous response was interrupted and ended with `[previous_response]`. Continue from where you left off.
```

The other is retrying the request, which applies in error handling or incomplete-response handling when there is no UX penalty.